**Decision guide: which Claude Agent SDK demo matches your task?**

The repository `anthropics/claude-agent-sdk-demos` holds Anthropic's demo applications for the Claude Agent SDK. Four of them are built around a recognizable job. All are for local development only and should not go to production or be used at scale.

**If your project involves a mailbox,** study the Email Agent in the `email-agent` directory. It is an email assistant that works over IMAP, a standard protocol for accessing email. It can display your inbox, find emails through agentic search, and give AI-powered help with email. This demo is still in development.

**If your data lives in spreadsheets,** open the Excel Demo in `excel-demo`. It demonstrates working with spreadsheets and Excel files using Claude.

**If you want a short document assembled from web findings,** look at the Resume Generator. It searches the web for a person's name, drawing on LinkedIn, GitHub and news, and puts the findings together as a one-page `.docx` resume.

**If a topic should be divided among several agents,** choose the Research Agent. This multi-agent system coordinates specialized subagents: it breaks a research request into subtopics, spawns researcher agents that search the web in parallel, and synthesizes what they find into a detailed report. It is also the demo that shows detailed tracking of subagent activity.

The last two both use web search, so decide by the result and the pattern you want to see. The Resume Generator yields one page about a person, while the Research Agent yields comprehensive reports and shows parallel subagents.